Building a widget merely to ask for a name and a wallet list adds unnecessary latency. For that reason, a TRES Finance onboarding in Claude Code opens in plain chat text: initial questions, the roadmap and the transitions between steps avoid AskUserQuestion widgets, interactive forms, HTML widgets and show_widget. Sub-skills may still use visuals later where they need them, for example recon gap tables or balance validation dashboards. This rule comes from the tres-onboarding skill in the TRES Finance plugin.